New key or last year's key? A florist delivery network faces that choice for its Claude-written gift-card messages, and developer Samir wants to know how each path handles the tag that identifies his Anthropic organization.

With customer-managed encryption keys (CMEK) on Google Cloud KMS, a new key receives the organization label as it is created. In gcloud:

```bash
gcloud kms keys create <your-key-name> \
  --project=<your-project-id> \
  --location=<region> \
  --keyring=<your-keyring-name> \
  --purpose=encryption \
  --protection-level=hsm \
  --labels=anthropic-org-<ORGANIZATION_UUID>=true
```

In the Google Cloud console, the equivalent is **Additional settings**, then **Add label**, with key `anthropic-org-<ORGANIZATION_UUID>` and value `true`, before clicking **Create**. The UUID is the Anthropic organization ID in lowercase, without `org_`.

Last year's key is also usable for Claude CMEK, on the condition that Samir adds this same label to it first, before granting Anthropic access.